**Prefix check: what it compares and the swap it allows**

The prefix check runs on Claude models with preserved thinking, for example `claude-mythos-5-2` and `claude-haiku-5-5`. It tests each earlier thinking block against the conversation that produced it. Compaction alters that conversation, since a summary takes the place of older messages. The check accepts the swap when the Claude API wrote the summary, so thinking in the turns kept after the compaction block can stay valid, provided the other conditions for kept thinking hold. The feature is in beta with the header `compact-2026-09-04`.